TRY, the Norwegian advertising and marketing group, operates through a portfolio of companies. Anthropic's case study on TRY's use of Claude Enterprise names six of them: TRY Reklame, TRY Råd, TRY Opt, TRY Dig, TRY Design and TRY Studio. The list is not complete, since the case study adds that there are more companies in the portfolio.